**Q: What figures show up in the report from Claude Security's early reachability audit?**

The audit, stage 2 of the attack-surface-analysis skill in the Claude Security plugin for Claude Code, reports numbers rather than adjectives:

- entry points inventoried
- lines of code (LoC) reachable before each boundary, absolute and as a percentage of core LoC, recording what was counted as "core"
- items per boundary and per intent class
- state-ordering findings by shape
- unintended-early and boundary-bookkeeping findings by boundary
- unproven items, whose trace could not be completed, listed separately

Where a boundary is configuration-created, as when authentication is optional or off by default, LoC is reported under both the default configuration and the one enabling the strongest authentication the program supports.